**A colleague told me to "add the two betas" before trying dreams. Which two, and why do they exist at all?**

Your colleague means beta headers. A beta header is how you reach an experimental feature or a new model capability before it becomes part of the standard Claude API. Dreams, which reorganize an agent's memory store in Claude Managed Agents, are in research preview and list two required headers: `managed-agents-2026-04-01` and `dreaming-2026-04-21`. They are not interchangeable, because dream endpoints require `dreaming-2026-04-21` and session calls use `managed-agents-2026-04-01`. Memory store calls use another header, `agent-memory-2026-07-22`. With an SDK there is nothing to add by hand, since it sets the right header on every call.